Requalification lead time is the last item that `supplier-quote-request` notes when it receives a supplier-caused flag in the claude-for-manufacturing plugin. The flag, emitted by `root-cause-capa`, says that a vendor caused a defect and starts a search for an alternate source once approved. The contract gives the reason for the note: an alternate cannot just start shipping, which is why starting early is the value.